**Where do Claude Tag's allow and block rules get enforced? Is Claude just told to respect them?**

They're applied in the network layer. Claude Tag routes a network request through Agent Proxy, the name of that layer. Say Claude runs `curl` against `status.example.com` in your support channel: Agent Proxy checks the request against the domain entries (per-host allow or block rules) in the Bundles that apply there. A matching allow entry lets the request pass, and a matching block entry refuses it. Entries depend on Agent Proxy, and a self-hosted environment might bypass it. Block entries also miss some routes, such as Claude's fetch tool. The Claude Tag API for managing entries is in beta, for Claude Enterprise organizations only.